**Surely a Skill without a script is too vague to be reliable?**

*I was taught that Agent Skills for Claude should always pin things down in code.*

Some tasks are best served by text alone. These are high-freedom instructions, and they fit when multiple approaches are valid, decisions depend on context, and heuristics guide the approach. Code review is such a task:

```markdown
## Code review process

1. Analyze the code structure and organization
2. Check for potential bugs or edge cases
3. Suggest improvements for readability and maintainability
4. Verify adherence to project conventions
```

The steps tell Claude what to examine and leave the judgment to it. Specific scripts with few or no parameters are the low-freedom option, meant for fragile, error-prone operations.